# When the Claude Code background service exits early

Claude Code hosts background sessions, the ones you start with `/background` or `claude --bg`, in a separate process called the background service. A session can open only after that service accepts connections. If the process that Claude Code launched quits before reaching that point, the session doesn't open and you see:

```text
Couldn't reach the background service (background service exited before it became reachable (exit code N): <the service's first error line>) — run 'claude daemon status'
```

The text in parentheses is the diagnosis. It carries the exit code or signal, followed by the first line the service printed before it quit, and that line names what stopped it. A service that quit without printing anything leaves nothing to quote, so the message reads `nothing on stderr` in that position.

The opening words depend on how you got there. Opening a session from agent view, where sessions appear as rows, puts the identical reason after `Couldn't start the background service`.

Recovery has no separate restart step. Correct whatever the quoted line names, then open the session or dispatch it again, because the next attempt launches the service again. To learn whether a service is up at this moment, run:

```bash
claude daemon status
```

Versions before v2.1.246 gave far less to work with. An early exit surfaced only after a 45-second wait, as `background service did not become reachable within 45s`, and the service's own error line was missing. Later versions report the failure together with that line.